**Four mistaken assumptions about the computer use tool**

The computer use tool lets Claude take screenshots of a desktop and control its mouse and keyboard. Each assumption below leads to a wrong plan.

**"A Managed Agents session can drive the desktop."** Claude Managed Agents does not offer the computer use tool. Wherever computer use is supported, the API listed for it is the Messages API, and the developer's application runs each call in an environment it controls.

**"Filling in web forms calls for computer use."** When the work never leaves the browser, the browser use tool is the closer match. With it, Claude navigates, reads and interacts with webpages inside a browser environment that the developer runs.

**"Bedrock has one model list."** It has two. Claude Fable 5.2, Mythos 5.2, Opus 5.6 and Sonnet 5.6 appear for Amazon Bedrock (bedrock-runtime) and are absent from Amazon Bedrock. Claude Mythos 5 goes the other way: Amazon Bedrock has it and bedrock-runtime does not. The available models that the two share are Claude Fable 5.1, Fable 5, Mythos 5.1, Opus 5.5, Opus 5, Opus 4.8, Sonnet 5.5, Sonnet 5 and Haiku 5.5.

**"Both Microsoft Foundry hostings offer the same models."** Foundry hosted on Azure has the shortest computer use list of any platform. Its available models are Claude Opus 5.5, Opus 5, Opus 4.8, Sonnet 5.6, Sonnet 5.5, Sonnet 5 and Haiku 5.5. Claude Opus 5.6 and all Claude Fable and Claude Mythos models are missing there, although Foundry hosted on Anthropic lists them.